While debugging a text-adventure game server, a Java developer wants the Claude client to report to the tracing pipeline he built for the game, and he wants the content setting for traces fixed in code instead of depending on each machine's environment.

Both settings belong to `OpenTelemetryOptions` in the Anthropic Java SDK. The tracer provider, the OpenTelemetry object that produces and exports spans, is set directly on the options builder. The content mode is nested one level deeper, under `traces`, and needs its own `toBuilder()` and `build()`:

```java
var envOptions = OpenTelemetryOptions.fromEnv();
var client = AnthropicOkHttpClient.builder()
    .fromEnv()
    .openTelemetry(envOptions.toBuilder()
        .tracerProvider(tracerProvider)
        .traces(envOptions.traces().toBuilder()
            .contentMode(OpenTelemetryContentMode.CONTENT)
            .build())
        .build())
    .build();
```

The client now uses his `tracerProvider` and the `CONTENT` content mode. Because both builders start from `envOptions`, the other options read from the environment are kept. `OpenTelemetryOptions` and `OpenTelemetryContentMode` are imported from `com.anthropic.core.opentelemetry`.